A bowling league's scoring app lives on GitHub, and its volunteer developer has been zipping up the project by hand whenever an agent should review it.

A Claude Managed Agents session can mount the repository instead, through a `github_repository` entry in `resources`. In Python:

```python
import os

session = client.beta.sessions.create(
    agent={"type": "agent", "id": agent.id, "version": agent.version},
    environment_id=environment.id,
    async_tools={"type": "enabled"},
    resources=[{
        "type": "github_repository",
        "url": "https://github.com/owner/repo",
        "mount_path": "/workspace/repo",
        "authorization_token": os.environ["GITHUB_TOKEN"],
        "checkout": {"type": "branch", "name": "main"},
    }],
)
```

Each field has one job. `url` identifies the repository. `mount_path` is where it is mounted, here `/workspace/repo`. `checkout` selects the branch, `main` in this case. `authorization_token` carries the GitHub token, read from the `GITHUB_TOKEN` environment variable. The agent and the environment already exist before this call is made.